**The subagent hand-back call in auto mode**

The hand-back call is a dedicated call through which a subagent reports to its caller when Claude Code is in auto mode. Claude Code 2.1.271 introduced it, and the safety classifier reviews it. Before this change, the review covered the subagent's last message and took place after the fact.